Where a Claude request is sent decides which features it can use. Web fetch, for instance, is GA through Anthropic's own API and missing from two of the cloud providers. Five platforms are in play: Microsoft Foundry, Google Cloud Vertex AI, Amazon Bedrock, Claude Platform on AWS (P-AWS) and the first-party Claude API (1P). On any one of them a given feature is generally available, in beta, unsupported, or unconfirmed. That last status records that support has been neither verified nor ruled out.